Open the tunnel's page in claude.ai before removing a Claude Enterprise MCP tunnel and look for three signs: a **Beta** badge, **Beta token**, or a missing **Connect tokens** section. If one of them applies, the tunnel is a research preview tunnel. Read "Upgrading from research preview" before going on to the removal steps.